# Three steps to an append-only integration

Append-only means that code adds to the end of a conversation and leaves earlier content untouched. It is the long-term fix for the Claude API's 400 "The block is bound to a different conversation" on preserved-thinking models such as `claude-fable-5-2`.

1. Find the change your code makes before a thinking block.
2. Stop making it, or new conversations can hit the error as well. Send an update at the end of the conversation instead.
3. For each running conversation, keep sending the `system` and `tools` of its last successful request.